**Need an investment memo out of Claude as a Word file. What should I ask for?**

After Claude has retrieved and analyzed the company's data, specify the length, the sections and the format. A prompt for a Microsoft memo:

```
Create a 2-page investment memo for Microsoft including: executive summary with investment recommendation, business overview with segment analysis, financial performance highlighting the trends we identified, valuation using fair value compared to current price, and key risks. Format as a Word document.
```

This is the Create phase of Claude's financial analysis workflow (Retrieve, Analyze, Create). Claude synthesizes the earlier analysis into a structured document suitable for initial screening or committee review.